**"C++/CLI Wrapper Patterns (For .NET Integration)": scope**

"C++/CLI Wrapper Patterns (For .NET Integration)" is a part of the Zoom plugin's UI Integration Guide for Zoom Video SDK Windows, in Anthropic's knowledge-work-plugins repository. A C++/CLI wrapper lets a C# app use a native C++ library. The guide presents these as general wrapping patterns, in its words "applicable to ANY native C++ library", and not as techniques limited to the Zoom Video SDK. Its examples use generic names such as `ManagedWrapper`, `NativeClass` and `native_sdk.lib`.